**Steps inside `integrate_datasets`**

`integrate_datasets`, from the scvi-tools skill's scRNA-seq integration reference in Anthropic's bio-research plugin, begins by adding batch labels and concatenating the datasets with scanpy's `sc.concat`. It copies counts into `adata.layers["counts"]` and subsets to batch-aware highly variable genes chosen with `flavor="seurat_v3"`. After model training, the latent representation goes into `obsm`, and neighbors, UMAP and Leiden clustering follow.

```python
adata = sc.concat(list(adatas.values()), label=batch_key)
adata.layers["counts"] = adata.X.copy()
sc.pp.highly_variable_genes(
    adata,
    n_top_genes=n_top_genes,
    flavor="seurat_v3",
    batch_key=batch_key,
    layer="counts"
)
adata = adata[:, adata.var["highly_variable"]].copy()
```